**Page structure of the tres-recon-gaps dashboard**

The tres-recon-gaps dashboard, the standalone HTML page from the TRES Finance plugin for Claude Code, begins with a sticky header holding the logo and a refresh timestamp that shows when the page was loaded. Below come a page title row, 5 summary metric cards, and a toolbar with a search input, 3 selects and an item count pill. Collapsible asset groups follow, each containing a table. The page also includes a plug modal overlay, an auto-fill modal overlay and a toast at the bottom-right.